**Comparison: three Automations.app Search Console skills by evidence and task**

The Claude marketplace plugin Google Search Console – Automations.app includes several read-only skills that work on Search Console data in different ways. The table compares three of them as their marketplace descriptions present them. CTR means click-through rate, the proportion of impressions that produce a click.

| Skill | What it looks at | What it does |
|---|---|---|
| `gsc-performance-baseline` | A Performance export or authorized report | Summarizes clicks, impressions, CTR and average position over comparable periods |
| `gsc-ctr-opportunities` | High-impression, low-CTR pages or query–page pairs | Prioritizes them and drafts testable title or snippet improvements |
| `gsc-page-query-overlap` | Query-by-page evidence | Investigates possible keyword cannibalization, URL swaps, or unhelpful duplicate landing pages |

The baseline skill is descriptive. Its job is to sum up four measures across periods that can fairly be compared, working from an export of the Performance data or from a report that has been authorized.

The other two can both involve the link between a search query and a page, yet their aims differ. With `gsc-ctr-opportunities`, the interest lies in pages or pairs that earn many impressions and a low CTR, and the work ends in a priority order plus draft titles or snippets to test. With `gsc-page-query-overlap`, the query-by-page evidence serves an investigation. Keyword cannibalization, the first issue it looks into, refers to pages of one site competing for the same query. The description says "possible keyword cannibalization", so the skill examines a suspicion, and it treats URL swaps and unhelpful duplicate landing pages as further things to investigate.